**Unset `inferenceModels` with a provider that gives no model list**

`inferenceModels` names the models for a third-party deployment of Claude Desktop. Version 19.39161.7 (2026-12-21) changed what happens when it is unset, a new session has no saved model, and the provider supplies no model list, as with Vertex AI, Bedrock Mantle, Foundry and some sign-in methods. Such sessions started on whatever `opus` meant after that release, or on `sonnet` with Foundry. The release pointed those names at Opus 5.6 and Sonnet 5.6 in most setups, with Bedrock Mantle keeping older models while it lacks the new ones. An older model has to be listed in `inferenceModels` to be kept.